The Print.com connector for Claude lets a user configure a print product in conversation, going all the way down to its finishing options. It also covers accessories: the user can discover add-ons relevant to a product and add them, and this applies to any product. Print.com BV lists this feature under the heading "Accessories & finishing", and the connector's tools include `get_product_accessories`.